**We hashed out a big decision in a long Slack thread. Can Claude write it up? I figured it only does summaries.**

It does more than summarize. Claude Tag, which is Claude in Slack, has a use case called "Turn threads into docs and tickets" that anyone can use. From a discussion it can produce a decision doc, a status memo, a ticket, a send-ready reply, or a hosted web page. For your thread, mention `@Claude` and ask for a decision doc. No connection, meaning a tool that an admin linked for the channel, is required. Google Drive or an issue tracker such as Linear, Jira or Asana is optional.